**Q: I'd like to block a connector tool for people using Claude Code in the desktop app but leave it working in regular claude.ai chat. Where's the separate switch?**

There isn't one. The `blocked` setting in your organization's per-tool controls on claude.ai connectors is shared: the Claude desktop app and claude.ai chat honor the same setting that Claude Code does. Block a tool and Claude loses it in chat as well, so withholding it from the desktop app's sessions while chat keeps it isn't possible.

One side effect to know about: when every tool on a connector is blocked, the desktop app skips that connector entirely.